**Declaring code execution for Claude and choosing a version**

To make code execution available in a request to `POST /v1/messages`, add an entry to `tools` and choose which version of the tool you want. The Claude Messages API accepts `code_execution_20250522`, `code_execution_20250825`, `code_execution_20260120` and `code_execution_20260521` as the entry's `type`. An entry for one of them reads:

```json
"tools": [
  { "type": "code_execution_20250825", "name": "code_execution" }
]
```

Whichever version you select, the `name` stays `"code_execution"`.